**Starting a long-running worker for a managed agent (Python)**

To keep a process serving a self-hosted environment until you cancel its task, give the Anthropic Python SDK's beta worker an environment ID, an environment key and a working directory, then await `run()`. Leaving out `tools` gives every session the standard `beta_agent_toolset_20260401(env)` set:

```python
import os
from anthropic import AsyncAnthropic

client = AsyncAnthropic()

await client.beta.environments.work.worker(
    environment_id=os.environ["ANTHROPIC_ENVIRONMENT_ID"],
    environment_key=os.environ["ANTHROPIC_ENVIRONMENT_KEY"],
    workdir="/workspace",
).run()
```

For custom tools, pass a list, or a function that receives each session's `AgentToolContext`, such as `tools=lambda env: [*beta_agent_toolset_20260401(env), deploy]`, where `deploy` is your `@beta_async_tool` function. The standard `bash` tool is unrestricted on the host, so isolate the worker.